Alerts about code findings have stopped reaching a ticket queue that a DevOps engineer at an energy company maintains, although the same team's Slack notifications were never part of the problem. His small receiving service verifies a signature on every incoming message.

The messages are webhooks, automatic notifications sent to another system, and they come from Claude Security. With the move to the latest version, described in the Claude changelog entry dated November 23, 2026, webhooks other than Slack get a new signing secret and signature format. Any receiver that checks signatures has to be updated, or its messages are dropped. Both the secret and the format changed, so he needs to update his service for both. Slack webhooks are excluded from this change.